**My boss wants a low-risk trial of bring-your-own-key encryption on Claude Enterprise before committing. What's the safe way to run it?**

Run the trial in a separate organization. Your production organization is the wrong place, for two reasons. First, adding a customer-managed encryption key (CMEK) on Claude Enterprise can't be undone. The key can't be removed from the organization or replaced once it's in. Second, CMEK on Claude Enterprise covers the entire organization, and adding the key turns off or changes some features for every user. Add the Azure Key Vault key in the separate organization, check how the changed features affect your team's work, and decide about the main organization afterward.